A legal operations lead runs separate reviews for leases and for filings. She wants to set them up, look them over, revise them and keep things organized, all while working in Claude. The Kolena connector for Claude has tools for this. A Kolena Agent is a document review, described in natural language, that Kolena codifies so the same rules apply to later documents.

Four tools manage Agents:

```
kolena_create_agent
kolena_get_agent
kolena_list_agents
kolena_update_agent
```

Three tools manage folders:

```
kolena_create_folder
kolena_list_folders
kolena_update_folder
```

Both groups offer create, list and update. Only Agents have a separate get tool. For her new lease review the matching tool is `kolena_create_agent`, and for revising the filings review it is `kolena_update_agent`.